**Could I replay a cloud session exactly as Claude saw it, using the transcript from the Compliance API?**

No. The remote session messages endpoint, available to Claude Enterprise organizations, gives you user prompts, assistant responses, tool calls and tool results. Thinking blocks and images are left out.

The input side has gaps as well. A transcript does not include every message that Claude received, so an assistant reply may respond to something that you can't see in the data.

Be careful with roles, too. The value `user` in `role` doesn't establish that a human typed the message. In Claude Tag, for example, posts that an app makes through a person's Slack account can appear as `user` messages. Treat the transcript as a record of the conversation with known omissions.